**Designing a workbook for owners who read one tab**

Business owners open a workbook's first tab and often go no further, so that tab has to carry the headline numbers. It is therefore a Summary tab that repeats the chat summary's metrics as a clean table with comparisons. After it comes a tab for each metric group (sales by location, accounts receivable aging and labor detail are examples), and a Raw data tab closes the file. Claude is given this sequence, and the reason for it, in the output template of report-builder, a skill in Anthropic's small-business plugin.